Keep-tail compaction is the beta form of on-demand compaction on the Claude Messages API that summarizes older turns and sends the most recent turns word for word after the summary block. The kept turns go back exactly as they are in your history, thinking blocks included. If you send thinking blocks back on a model with preserved thinking, those blocks carry an extra requirement: the thinking in the kept turns stays valid only while the conditions for kept thinking hold. One of those conditions restricts the position of the cut between summarized and kept messages.